**Beta header values removed in the Anthropic SDK for Rust 0.2.0**

Version 0.2.0 of the Anthropic SDK for Rust (2026-12-16) removed deprecated beta header values as a breaking change. Delete these from requests: `message-batches-2024-09-24`, `prompt-caching-2024-07-31`, `pdfs-2024-09-25`, `token-counting-2024-11-01`, `token-efficient-tools-2025-02-19`, `extended-cache-ttl-2025-04-11`, `cache-diagnosis-2026-04-07` and `ce-user-management-2026-07-13`. Two others need different handling. `files-api-2025-04-14` and `skills-2025-10-02` select the beta response shapes, so pass them as strings until you have followed the Files API and Skills migration guides.